Owen, a QA engineer, wants to compare how Claude Code behaves when tools from his MCP (Model Context Protocol) servers load at startup and when they load as needed. After the comparison, he'd like to stop typing his choice at every launch.

The setting is `ENABLE_TOOL_SEARCH`, which controls tool search, the feature that defers MCP tool definitions until Claude needs them. For his trials, he puts the value in front of the `claude` command:

```bash
# Use a custom 5% threshold
ENABLE_TOOL_SEARCH=auto:5 claude

# Disable tool search entirely
ENABLE_TOOL_SEARCH=false claude
```

With `auto:5`, tools load upfront while their definitions total under 5% of the context window, and tool search turns on at 5% or more. With `false`, all MCP tools load upfront. Once he settles on a value, he sets it in the `env` field of settings.json instead.